A developer building a warehouse maintenance assistant on Claude in Microsoft Foundry wants the model to run in the United States. He has heard that the request parameter for this doesn't apply on Foundry, and concludes that the extra charge attached to it won't reach him either.

The first half is right: `inference_geo`, the Claude API parameter that selects where inference runs, is not applicable on Claude in Microsoft Foundry. Deployments hosted on Azure can use the US Data Zone Standard deployment type, which keeps inference within the United States. His conclusion about price is wrong. The 1.1x multiplier that US-only inference carries on Claude 4.6 and later models also applies to Azure-hosted Foundry deployments of the US Data Zone Standard type. His budget for that deployment should use 1.1x the standard rate.